**Two ways to add a claude.ai plugin catalog to Claude Code**

Where plugins sync from your claude.ai account in the terminal and Claude Code is v2.1.273 or newer, a marketplace that claude.ai lists can be added from a session or from the shell. In a session, the **Marketplaces** tab of the `/plugin` panel shows these catalogs, and selecting one adds it. In the shell, list them first, take the name shown under `From claude.ai:`, and pass it with the `--claudeai` flag:

```bash
claude plugin marketplace list
claude plugin marketplace add --claudeai claudeai-organization-library
```